At least one character, at most 64, and nothing except alphanumerics, hyphens and underscores: these limits govern how a request is named inside a batch sent to Claude. A label like `chapter_12-draft` satisfies them, while `chapter 12: draft` breaks them with its spaces and colon. The field that holds this label in the Message Batches API is `custom_id`, which must also be unique, and its format is expressed as the regular expression `^[a-zA-Z0-9_-]{1,64}$`.